**Registering an order lookup for Claude in Go**

Three things make up a tool that the Anthropic Go SDK's beta tool runner can execute for Claude: a name, a description of what it does, and the function that does the work. One constructor joins them and returns the finished tool together with an error to check. That constructor is `toolrunner.NewBetaToolFromJSONSchema`.

```go
type LookupOrderInput struct {
    OrderID string `json:"order_id" jsonschema:"required,description=The order number"`
}

orderTool, err := toolrunner.NewBetaToolFromJSONSchema(
    "lookup_order",
    "Look up the status of an order",
    func(ctx context.Context, input LookupOrderInput) (anthropic.BetaToolResultBlockParamContentUnion, error) {
        return anthropic.BetaToolResultBlockParamContentUnion{
            OfText: &anthropic.BetaTextBlockParam{Text: "Order " + input.OrderID + " has shipped"},
        }, nil
    },
)
if err != nil {
    log.Fatal(err)
}
```